**The `toolset_name` field on Claude API `tool_use` blocks**

`toolset_name` is an extra field that appears on a `tool_use` block when Claude calls a member of the computer use or browser use toolset. Its value is `"computer"` or `"browser"`. On such a block, `name` holds the specific member tool being called, for example `screenshot` or `navigate`. Application code that routes these calls to handlers should look at `toolset_name` and `name` together.